A product manager writes a ticket titled "Add tracking to onboarding flow" and is surprised when someone from legal stops by the next day. How did they notice a ticket he never sent them?

His legal team runs the launch-watcher agent from the product-legal plugin in Anthropic's claude-for-legal repository, which scans Jira or Linear tickets launching in the next 30 days. Beyond the patterns in the company's risk calibration table, it flags tickets that mention privacy trigger keywords. These include "new data", "collect" and "tracking"; "health", "medical" and "HIPAA"; and "personal data", "PII" and "user data". Changes to "terms", "policy" or "agreement" are flagged as well. The word "tracking" in his title was enough to put the ticket on the list that the agent posts to the legal channel.